Tidying up a game-modding assistant on Claude Opus 5.5, a developer cuts the project's setup notes out of the opening message of chats already under way. Earlier reasoning stops verifying, and the diff script `prefix_diff.py` flags `messages[0]`.

The break is `first_message_rewritten`. Preserved thinking on the Claude API requires the conversation before a replayed `thinking` block to be unchanged, and moving text out of the first user message is an edit, just like rebuilding it from live state. The typical line is `messages[0] (user) content[j] changed at char N`, often with `system` in `sections`.

Announce context once and freeze it. When the setup changes, append a message that describes the delta. One exception applies: a file or stored memory that the user wouldn't expect Claude to trust, such as a stranger's mod readme, goes only in a `tool_result` block, first version included.